Proving that a Docker Compose MCP tunnel in Claude Enterprise carries traffic takes an actual tool call, made by a member of your organization. The sequence has two parts: signing in to the MCP server's connector, and then asking Claude to use any one tool that the connector offers. For the sign-in, the member locates the connector among their own connector settings in claude.ai and uses its **Connect** button.